**Q: Toy examples only get me so far. Does Anthropic keep its own Claude Code plugins somewhere I can read the real directory structure?**

Yes. Anthropic's plugins are on GitHub in the `anthropics/claude-plugins-official` repository, under the `plugins` directory:

https://github.com/anthropics/claude-plugins-official/tree/main/plugins

They are complete worked examples of the Claude Code plugin layout, in which a plugin root directory contains the manifest at `.claude-plugin/plugin.json` and component directories such as `skills/`. Two examples you'll find there are `feature-dev` and `code-review`. If you have only built a single-skill plugin so far, browsing that directory lets you compare your own folder arrangement with finished plugins that Anthropic wrote using the same layout.